**Keeping user access intact when replacing an SSO provider for Claude**

An organization whose people already sign in to Claude or Claude Console through single sign-on (SSO) may need to move them to another provider while keeping their access and avoiding disruption. Anthropic's procedure for this case is the identity provider (IdP) migration, a set sequence of steps for going from the old IdP to the new one. A working SSO configuration is its starting point, so first-time SSO setup is a separate process and is not covered by it.